"Following up" and "Quick question" are examples of vague subject lines, and "I've been following your company for a while..." is an example of fabricated familiarity. Both kinds of writing are to be kept out of sales outreach, along with filler openings ("I hope this email finds you well"), defensive openings ("I know you're busy but...") and messages of several paragraphs that make several asks. The list applies to all channels and comes from the compose-outreach skill in the partner-built Common Room plugin.